**Is LangSmith the partner that does simulations? I want to monitor my Claude agent and simulate runs, and that's the name that stuck in my head.**

You're likely thinking of Raindrop. Among Anthropic's partners for Claude OpenTelemetry traces, Raindrop is the one described as agent monitoring and simulations. LangSmith is a partner too, but it is described as an agent engineering platform.

Either can be where your traces go. A trace is the full record of one request through your system, and the Claude API and the Anthropic SDK can produce them for Messages API requests, tool uses and Managed Agents sessions. They are sent with the OpenTelemetry Protocol (OTLP), which also opens up any non-partner platform that accepts it.